**What is a Tasklet agent made of, and what happens if my app has no integration or API?**

Anthropic's case study describes every Tasklet agent as a long-lived Claude conversation with three core capabilities. Connections provide reach: Tasklet has 3,000+ pre-built integrations, can connect through MCP, and can have Claude read API documentation on the fly to construct a working connector for any HTTP service. Triggers make the agent fire automatically on a schedule or on events such as a new email, a webhook or a calendar entry. Computer use is the fallback. When no API exists, Claude spins up a browser in a cloud VM and navigates the web interface directly. Tasklet's product used Claude Sonnet 4.6 and Claude Opus 4.6 at the time.